A hotel chain using a guest-messaging bot once capped the bot's Claude spending at $300 a month. Going through approval again later, its administrator skipped the amount and assumed the old maximum was gone. The bot's developer, who uses Linked billing (a beta part of Claude Platform OAuth), can explain otherwise. **Continue without a limit** saves no new spend cap, which is the monthly limit on what the app can bill the customer. A cap the customer saved earlier for that app stays in force, so the $300 still applies. Had the chain never saved one, its default cap would apply. The administrator can change the cap on the Linked platforms page at `https://platform.claude.com/keys/linked-platforms`. These rules describe a live app; until an app is live, other cap rules apply.